Which Claude models can write up to 300k output tokens? On the Message Batches API, the supported set is Claude Haiku 5.5, Claude Sonnet 4.6, Claude Sonnet 5, Claude Sonnet 5.5, Claude Opus 4.6, Claude Opus 4.7, Claude Opus 4.8, Claude Opus 5, and Claude Opus 5.5. The limit applies to batch requests, not to synchronous Messages API calls, and it is in beta. All nine models unlock it with the same beta header:

```text
output-300k-2026-03-24
```